**What the proxy receives for keys and OAuth sign-ins**

Mei is writing handover notes for a retail data team. They saved a Google Cloud service account key in the organization's settings and also signed in to another service with OAuth, both for Claude Tag, Claude in Slack. She wants to record what actually arrives on the team's own machine when Claude uses each one.

The machine runs a self-hosted Agent Proxy, which adds credentials to requests from sessions in a self-hosted environment. What it gets depends on the credential:

- **Private key or Google Cloud service account key**: the key stays with Anthropic. The proxy gets only a token made from it, and the provider sets that token's lifetime.
- **OAuth sign-in saved as a bundle credential**: the proxy gets that service's access token.

Static secrets such as passwords differ, because the secret itself goes to the proxy when a request needs it.